The administrator who looks after a firm's CRM gets a request to connect it to an agent that writes pre-meeting briefings. Before approving, she wants to know which part of the agent will reach her system and what tools that part has.

In the Meeting Prep Agent managed-agent template from Anthropic's anthropics/financial-services repository, the answer is the `profiler` tier. Of the three tiers (`profiler`, `news-reader`, `pack-writer`), it is the only one with connectors, and those connectors are CRM and CapIQ (read-only). Its tools are `Read` and `Grep`. It does not touch untrusted documents, meaning the client-provided files and inbound emails that the template treats as untrusted. The connector addresses are supplied at deployment through `CRM_MCP_URL` and `CAPIQ_MCP_URL`, so those are the values she would hand to the deploying engineer.